**We gave the self-hosted Claude Managed Agents server more RAM after upgrading. Where does that number go in the old release's files when we revert?**

It depends on how you deploy. On Kubernetes, set it in `server.resources.limits.memory`. On Docker Compose, set it on the server's service in the old `docker-compose.yml`.

Repeat whatever memory limit your server has now, and do it while preparing the old files, before the rollback. The pre-upgrade files know nothing about the increase, and a session that has outgrown the old release's limits ends permanently at its next turn. The step belongs to both rollback methods, redeploy and restore.